Project coordinator is the setting that an owner turns on to enable the new version of Claude projects for an organization. The new version is in public beta on Team and Enterprise plans. Once the setting is on, users open Projects in the sidebar on the web, in Claude Desktop, or in Claude Mobile, and select "New project."